Two graduate students share an office and both use the same AI assistant. Kenji hit a cap on his use early in the afternoon, while Amara kept working. He has been uploading long interview transcripts into one ever-growing conversation, and he wants to know why he ran out first.

The assistant is Claude, and Anthropic's claude.com homepage states that usage limits apply. It names three things that decide how fast someone reaches a limit: "the model you use, how long your chats are, and how large your files are."

Those three factors give Kenji what to compare with Amara: which model each of them used, how long their chats ran, and how big their files were. His long conversation and large transcripts are two of the factors Anthropic lists.